Context compaction, which replaces a conversation's history with a summary, is valuable for user-driven chat applications built on Claude even when they use no tools. The November 24, 2025 Claude Cookbook points out that the growth comes from the exchange itself: a user asks, Claude answers, the user requests clarification, and this repeats dozens or hundreds of times. Without compaction, each API call by turn 50 sends all 50 exchanges. Since the Anthropic Python SDK's `compaction_control` works with `tool_runner`, such apps compact manually, while server-side compaction is recommended for Opus 4.6.